**Who at Zapier made the remark about "reps" and Claude Cowork, and what was the exact line?**

That was Joe Stych, Zapier's Head of Product Marketing. Anthropic's customer Q&A asked three Zapier employees whether Claude Cowork changes what it means to be good at their jobs. Stych answered that being good at the job looks different now, and continued: "It's less about doing the reps and more about knowing which reps to do." In his view, the emphasis moves from performing the repeated work toward choosing which work is worth performing. Elsewhere in the interview he said that what's hard now is judgment, such as knowing when a line sounds wrong or catching a bad metric before it ships.